`claude-sonnet-4-5-20250929` and `claude-sonnet-4-5` are the two identifiers of Claude Sonnet 4.5, and neither works on the Claude API after the model's retirement there on November 30, 2026. Every Claude API request to the model returns an error. Anthropic's recommended upgrade was Claude Sonnet 5.5. The retirement notice concerned the Claude API, and the Model deprecations page is the place to check which dates apply on other platforms.